How much should be spelled out? A developer at a moving company asks this about three chores for Claude: suggesting how to pack an odd assortment of rooms, producing quotes in the usual layout, and running a touchy overnight sync that breaks if steps are swapped.

Agent Skills on Claude Platform answer with degrees of freedom: the specificity of the instructions should match how fragile and how variable the task is.

* **Low freedom** fits operations that are fragile and error-prone. The overnight sync belongs here.
* **Medium freedom** fits tasks where a preferred pattern exists and some variation is acceptable, like the quotes.
* **High freedom** fits tasks where multiple approaches are valid, like the packing advice.

The developer judges each chore separately, asking how easily it goes wrong and how many good ways there are to do it.